**Two ways to set up a queue for your own worker**

The first step toward running Claude Managed Agents tools on your own hosts (the beta self-hosted sandboxes feature) is an environment for your worker process to serve. Without code, visit `platform.claude.com/environments` in the Claude Console, press **Create environment**, and choose the **Self-hosted** option in the **Hosting** setting. With the Python SDK, pass the type `self_hosted` in the `config` argument of `client.beta.environments.create`:

```python
client = anthropic.Anthropic()
environment = client.beta.environments.create(
    name="self-hosted",
    config={"type": "self_hosted"},
)
```